Subscribers to a genealogy research agent notice a different style after its move to Claude Opus 5.6. Reports are shorter, and the agent sometimes starts searching records before saying what it intends to do. The interface has a "plan" panel that now stays empty at first.

These match known differences. Compared with Claude Opus 5.5, Claude Opus 5.6 writes more concisely, can read more on research tasks, and can begin calling tools before it states a plan. A migration should include a prompt review, and Anthropic's Prompting Claude Opus 5.6 guidance covers how to steer these behaviors.

One more check applies to older starting points. If the prompts were tuned for Claude Opus 5, 4.8, 4.7, 4.6, 4.5, or 4.1, or for Claude Sonnet 5, the developer should also compare those instructions with the Prompting Claude Opus 5.5 guidance.